*I'm new to this. Is there some zero-cost smoke test that tells me whether our summarizer ruins Claude Mythos 5.1's earlier reasoning?*

Yes: send your captured requests to the Claude API's `/v1/messages/count_tokens` endpoint in `error` mode. Claude Mythos 5.1 has preserved thinking, which binds each thinking block to the history before it, and the counting endpoint verifies that binding while costing nothing and sampling nothing.

```text
python3 shared/preserved-thinking-migration/drop_block_probe.py captures/ --yes --count-tokens --mode error
```

Each 400 marks a break, so you learn whether anything is broken and where. You won't learn how many blocks were lost, because this endpoint returns no `input_transformations`, the response array with one entry per dropped block. Getting that number takes a paid `/v1/messages` replay in `drop_block` mode.